`/v1/memory_stores/{memory_store_id}/memories` is the collection path for memories in Claude Managed Agents (beta). A memory is one text document kept inside a memory store, which is workspace-scoped storage that survives across sessions. Each memory may be at most 100KB. The limit applies to every document individually. Requests to this path use the memory store beta header:

```
anthropic-beta: agent-memory-2026-07-22
```

Adding `managed-agents-2026-04-01` alongside that header on the same request returns a 400.